The backup restore in self-hosted Claude Managed Agents puts a database backup in place of the deployment's current database. Its main cost is lost data: whatever clients have written since the backup started is discarded. The cutoff is the moment the backup began, not the moment it finished. The loss applies to both uses of a restore, whether it's part of rolling back an upgrade or is performed while staying on the release that you already run.